`wait_20261101` should be in `tools` on a conversation's opening request and stay there on each later request that sends `tools`. It's the wait tool of async tools on the Claude Messages API, which Claude Opus 4.8 and newer models call to pause for slow custom tool results. Adding the entry partway through alters `tools`, and that has two effects: the prompt cache is invalidated, and earlier thinking blocks can be affected.

```json
{ "type": "wait_20261101", "name": "wait", "max_wait_seconds": 600 }
```